A new hire named Lucía follows a colleague's advice from a previous job: to flag a Claude Code bug in VS Code, click `/` and pick the bug-report item. She opens the menu on her work laptop, scrolls through it twice, and the item isn't there.

One cause is company policy. In the Claude Code VS Code extension, **Report a problem** doesn't appear in the command menu, the list that opens when you click `/` in the prompt box, if your organization's policy turns product feedback off.

Lucía can check by typing `/bug` or `/feedback`. With feedback disabled by policy, both commands show `Feedback is turned off by your organization's policy or this environment's settings.` instead of opening the report. Reporting a problem from the extension also requires Claude Code v2.1.229 or later.